Giving a Claude Managed Agents (beta) session access to persistent memory is a decision made when the session is created, because attachment can't happen later. The create request lists the store among its `resources[]`, using an entry whose `type` is `"memory_store"` and whose `memory_store_id` identifies which store to use. A developer who wants an agent to reach memory kept from earlier sessions therefore includes `{"type": "memory_store", "memory_store_id": ...}` in the call that creates the session.